A design student following an April 2025 blog post wanted to add her first MCP server to Claude Code. An MCP server is a program that connects to Claude through the open MCP standard. The post promised that the tool would walk her through it one step after another, and she wondered whether that advice still held.

The post described the interactive MCP setup wizard, added in Claude Code 0.2.32 on April 2, 2025. In that release, this command added MCP servers through a step-by-step interface:

```
claude mcp add
```

The advice aged quickly. Version 0.2.108, released on May 13, 2025, deprecated the wizard interface in favor of other MCP commands. MCP commands that had arrived in the meantime included `claude mcp add-json <n> <json>` and `claude mcp add-from-claude-desktop`, both from version 0.2.36 on April 2, 2025.